**When PaidSync.ai's audit skill reviews a Bing Ads account, I assume it looks at conversion tracking before bids and budgets. Is that the order?**

That is correct. The `microsoft-ads-audit` skill, part of the Microsoft Ads Skills by PaidSync.ai plugin, audits a Microsoft Advertising (Bing Ads) account end to end, and conversion tracking is the first thing it examines. After tracking, it moves on to how the campaigns are structured, how the bid strategy compares with the account's conversion volume, the budgets, and lost impression share. Bid strategy is therefore reviewed against the number of conversions the account gets, and that review comes after the tracking check.